Forgetting to turn on rotation for a hand-made encryption key won't be caught by the Claude Console when you connect an Amazon S3 bucket for Enterprise Frontier Safeguards (beta) customer-owned storage. Neither will a key policy that differs from the required one, because **Test setup** only verifies that Anthropic can use the key through Amazon S3. Create a symmetric, single-region KMS key with rotation on, in the same AWS account and region as the bucket. The reference to copy the policy from and compare against by hand is the CloudFormation template.